# Migration checklist for PHP and Ruby teams: finding `X-Api-Key` in your code

Search the codebase for `X-Api-Key` in any letter case before adopting the Anthropic PHP or Ruby SDK release for Claude API version `2026-10-21`. These SDKs, like the Python, TypeScript, and Go ones, now send the key as `Authorization: Bearer <key>`, so each per-request use needs attention.

**PHP**

- [ ] `'extraHeaders' => ['X-Api-Key' => null]` leaves the key on the request now. For a request with no credential, set `Authorization` to `null`. If the removal covered the whole client, remove the header in a middleware.
- [ ] `'extraHeaders' => ['X-Api-Key' => $otherKey]` results in two keys going out, as the equivalent code does in Python, TypeScript, and Go. Set `Authorization` to `"Bearer {$otherKey}"`.

**Ruby**

- [ ] `extra_headers: {"x-api-key" => nil}` does not keep the key off anymore. Set `"authorization"` to `nil`.
- [ ] A different key for one request belongs in `"authorization"` as `"Bearer #{other_key}"`, not in `"x-api-key"`.
- [ ] If a proxy or gateway still reads `x-api-key`, move the key back with a middleware:

```ruby
send_x_api_key = lambda do |req, nxt|
  next nxt.call(req) unless req.headers["authorization"] == "Bearer #{api_key}"
  nxt.call(req.with(headers: {**req.headers.except("authorization"), "x-api-key" => api_key}))
end

client = Anthropic::Client.new(api_key: api_key, middleware: send_x_api_key)
```

- [ ] Look for `Anthropic::AWSClient`. Its constructor has no `middleware:` argument, so the last line above does not carry over. Supply the lambda on every request:

```ruby
request_options: {middleware: send_x_api_key}
```